Average reply size was how a developer at a medical-scheduling software vendor picked the output ceiling for a code-fixing agent. Typical turns fit many times over, yet a surprising share of jobs never finish.

Averages mislead here, since `max_tokens` applies to every response and one turn that exceeds it ends the whole attempt. An agent takes many turns, so a rare long one is likely to appear somewhere. Anthropic's internal repository tasks show the effect: given a higher cap, only 1.7% of Claude Fable 5.2's turns went past 16,384 tokens, but with the cap at 16,384, 85% of its attempts were ended by it.

The cap should be sized for the rare long turn. For agentic work that means `max_tokens` of 64,000, or the 128,000 maximum if a cut-off is costly, with streamed responses.